**How do EFS review files end up as tickets in our queue?**
*Chatty version: the bucket side is wired up, and now I want our support team to see these items without opening Cloud Storage all day.*

The link you need is a Pub/Sub subscription. In Enterprise Frontier Safeguards (EFS, beta) for Claude models on Google Cloud, once each bucket has notifications for the `review-cases/` and `review-notices/` prefixes, a file under those prefixes sends a message to the `efs-cases` topic. That happens for updated files as well as new ones, so one file can produce more than one message over time.

Messages reaching the topic don't alert anyone by themselves. Create a subscription for your ticketing or on-call tool, and Safety Cases and Safety Notices will reach your team as alerts.